**There's a `vaults.verify` permission on Claude Models on Google Cloud (Anthropic managed). Does it verify the whole vault, or what?**

No, it works on a single credential. `vaults.verify` is a Google Cloud IAM permission that authorizes exactly one route, which checks an MCP OAuth credential stored in a vault:

```
POST /v1/vaults/{vault_id}/credentials/{credential_id}/mcp_oauth_validate
```

No other vault or credential route depends on it. Reading a credential, for instance, is `vaults.get`, and changing one is `vaults.update`.

Of the three predefined roles, `roles/claude.user` and `roles/claude.admin` include `vaults.verify`. `roles/claude.viewer` is limited to `get` and `list` permissions, so a caller with only that role can't run the check, and Google Cloud answers the request with an HTTP 403 error.